In a data-pipeline builder, an analyst first talks through a design with Claude Fable 5.2, then clicks "Build" and walks away for an hour. The developer wants brisk replies during planning and deeper work during the build, all in one conversation, without losing the prompt cache.

Per-message effort does this. It is a beta feature, enabled with the `mid-conversation-output-config-2026-07-01` header, that changes the effort level inside a conversation and keeps the prompt cache. Effort sets how much the model thinks and how long turns take. Availability depends on the platform, so the developer should confirm support first.

The workflow plans and iterates at `medium`, which suits interactive work. On "Build," the app raises effort to `high`, which suits long unattended runs. A change holds until another replaces it, so if the analyst returns to chat afterward, the app must make a second change to get back to `medium`.